Ingrid maintains the machines for a small game studio. To save time she left deployment keys in the home folder of the account that launches Claude's coding work, reasoning that the proxy guards anything sensitive.

The self-hosted Agent Proxy (public beta) doesn't protect those files. A Claude Code session runs as the same user as its runner, the process that starts sessions. It can therefore read the secret that the runner starts with, and it may be able to read the runner's environment and any file open to that user. Some tokens on the runner work without the proxy too, among them that secret and some of a session's own tokens.

Two measures address this. Ingrid keeps the runner egress rule in place, and she limits the runner's privileges, secrets and host access, starting with removing the keys from that folder.